**What is `source_type` on a Claude Enterprise group?**

*Calling `GET /v1/organizations/rbac_groups` and each group has a `source_type`. I see `direct` and `scim`. What's the difference?*

The field records where the group came from. A value of `direct` marks a group created in claude.ai, while `scim` marks a group provisioned by your identity provider. Every group that the Admin API returns for a Claude Enterprise organization carries the field, so you can use it to split a report by origin, for example to list which groups come from your identity provider and which were made in claude.ai. Reading groups takes a key with the `read:rbac_groups` scope, or the read-only `read:org_audit` scope. These group endpoints are not available to Claude Console organizations.